**`stdout`, `stderr`, `return_code` and `content`: the Bash result fields**

These four fields make up a `bash_code_execution_result`, which the Claude API code execution tool returns after Claude runs a shell command. `stdout` holds output from a successful run and `stderr` holds error messages from a failed one. `return_code` is 0 on success and non-zero on failure. `content` lists one entry per file left in `$OUTPUT_DIR`, the command's output directory, and each entry's `file_id` retrieves that file through the Files API.

```json
{
  "type": "bash_code_execution_result",
  "stdout": "Hello\n",
  "stderr": "",
  "return_code": 0,
  "content": []
}
```